Analysts using a market-research agent complain that it has gone quiet. On Claude Sonnet 5, a live feed narrated each step while the agent queried data sources. Since the upgrade to Claude Sonnet 5.6, only a few short remarks appear, followed by long silences.

The narration consists of progress updates, which the model writes between tool calls. Claude Sonnet 5, Sonnet 4.6, Sonnet 4.5, Sonnet 4, Haiku 5.5 and Haiku 4.5 return them in `text` blocks. On Claude Sonnet 5.6, an update longer than a sentence or two arrives in a `thinking` block, which has no text by default, so a feed that renders only `text` misses it. An interface that showed updates using `between_tools` on Claude Sonnet 5.5 also stops showing them.

The team sets `display` in the thinking configuration to `"summarized"`, or to `"updates"` with the `thinking-display-updates-2026-08-18` beta header, and renders non-empty `thinking` blocks alongside `text` blocks in arrival order.